**`POST /v1/organizations/workspaces` (Claude API, beta)**

`POST /v1/organizations/workspaces` is the Create Workspace endpoint of the Claude API, and it belongs to the beta organization API. Calling it creates a new Workspace for an organization. The endpoint accepts two headers, both optional: `anthropic-version`, which is a string, and `anthropic-beta`, which is an array of beta values. The Workspace's settings travel in the request body.

```
POST /v1/organizations/workspaces
```